**Picking the right two files**

Mei, a security engineer, has rerun the certificate script for the proxy behind her company's Claude Code sessions. The output folder holds several files, and she intends to change only one of the proxy's two certificate authorities (CAs). She is tempted to copy the whole folder.

Claude Code's self-hosted Agent Proxy has a serving CA and an interception CA, and each has its own files. To replace the interception CA, Mei uses only these two new files:

* `interception-ca.pem`
* `interception-ca.crt`

The new `serving-ca.crt`, `tls.crt`, and `tls.key` belong to a serving CA replacement, so she leaves them unused. She adds the new interception CA beside the old one on every runner before restarting the proxy. The folder, which she set with the script's `DEST` value, gets deleted when she finishes, since private keys remain in it.